**JSON-RPC error `-32602` on an MCP task status check**

`-32602`, returned by a Model Context Protocol (MCP) server to Claude Code's `tasks/get` status request, is read as an unknown task ID. For a task in the background outside the cloud, Claude Code keeps asking for up to five minutes and then reports the outcome to Claude as unknown. In cloud sessions and claude.ai chats, expect about five minutes of retries as well, followed by a report that the server no longer knows the task.